Check two outside systems when you plan per-agent OAuth tokens. On the MCP side, confirm an `https` address that is free of any query and any `%` character, served over the streamable HTTP transport. On the authorization side, confirm that the server fits; open-source Keycloak is an option, though it takes extra setup. Both checks are prerequisites for workload authorization grants (beta) in self-hosted Claude Managed Agents.